**Fast mode model IDs on Microsoft Foundry and what they mean for fallback**

Claude fast mode on Microsoft Foundry comes with its own model IDs. That shapes how fallbacks, the models that take over a refused request, are chosen there. For every fallback, name a deployment of a different model, and pick one without `-fast`. The rule covers client-side fallback through the SDK middleware as well as retry logic written in your own application.